**The Billing page in Claude for Government**

The Billing page in the tenant admin area of Claude for Government is meant for tenant administrators. For each billing account, which is a pool of credit that Anthropic sets up for the tenant, the page shows the available balance along with any credit that expired unspent since credit was last added. Tenant administrators also set per-organization spend caps here. A spend cap limits how much any one organization can draw from its billing account.